**Q: I tried to work out which boolean to pass to `.asyncTools(...)` for a Claude Managed Agents session in Java. Is it `true`, or do I need to fill in some fields?**

Pass an object, with nothing set on it. `BetaManagedAgentsSessionAsyncToolsEnabledParams` is built without arguments, and handing the built instance to `.asyncTools(...)` on `SessionCreateParams.builder()` turns on async tools for that session:

```java
import com.anthropic.models.beta.sessions.BetaManagedAgentsSessionAsyncToolsEnabledParams;

SessionCreateParams.builder()
    .agent(agent.id())
    .environmentId(environment.id())
    .asyncTools(BetaManagedAgentsSessionAsyncToolsEnabledParams.builder().build())
    .build()
```

The class sits in `com.anthropic.models.beta.sessions`, the same package as `SessionCreateParams`. Send the finished params to `client.beta().sessions().create(...)`, with `agent` and `environment` being objects you created earlier.